**The `signature_delta` delta type**

`signature_delta` is the last delta of a streamed `thinking` block in the Claude Messages API. It carries a `signature`, and the client must keep that value with the block. The delta is sent with either value of the thinking `display` setting: `"summarized"`, where `thinking_delta` events carry a summary, and `"omitted"`, where their `thinking` strings are empty.